**Q: We rewrite old turns all the time and the Claude API has never complained. Surely Claude Opus 5.6 is no different?**

It is different. Claude Opus 5.6 runs a prefix check: when a `thinking` block comes back in a Messages API request, the `system` prompt, `tools`, and earlier messages must be unchanged, or the request returns a 400 error by default. Your current model may explain the silence:

- **Claude Opus 5, 4.8, 4.7, 4.6, 4.5, 4.1 and Claude Sonnet 5:** the check doesn't run.
- **Claude Opus 5.5 and Claude Sonnet 5.5:** the same request might return no error.
- **Claude Sonnet 5.6:** the rule matches Claude Opus 5.6, and earlier turns must also stay unchanged when a conversation switches models.